**We have one connector request pending. Can I file a second one alongside it?**

**Answer:** Usually not. You normally request the review for sign-up from your connector (beta) when the OAuth app has no other review open, and your earlier connector request counts as one.

Meanwhile, confirm the other conditions in the Claude Console. The app's status should be **Active**, and **Who can link** should read **Any Claude user**. An app still in **Testing** has to be published for review first, and one limited to your organization has to be opened to other people. Also show your Claude sign-in button to all visitors, since anyone who signs up through the **Continue with Claude** dialog box needs it to sign in again.